Elena supports Claude Code for teams on three clouds. She is rolling out version 2.1.332 and needs to know which model each short name now points to, and whether anything must be deployed first.

Claude Code 2.1.332 changed the `sonnet` model alias to Sonnet 5.5 on Google Cloud's Agent Platform and on Microsoft Foundry. It changed Foundry's `opus` alias to Opus 5.5. On Amazon Bedrock, `sonnet` stayed at Sonnet 4.5 in that release.

Foundry needs action, because 2.1.332 also changed the default model there to Sonnet 5.5. Elena has two options. She can deploy `claude-sonnet-5-5`, or she can set `ANTHROPIC_DEFAULT_SONNET_MODEL` to a model she has deployed. Her Foundry team has no Sonnet 5.5 deployment yet, so she sets the variable to one that already exists.